A postdoc merging files from two instruments finds that one writes dates with the month first and the other spells out the month name. He needs one format for the converted output.

For timestamps in Allotrope Simple Model (ASM) documents, the field classification guide of the instrument-data-to-allotrope skill specifies ISO 8601. The skill belongs to the Bio-Research plugin in the anthropics/knowledge-work-plugins repository. The guide's example is:

```
2024-01-15T10:30:00Z
```

The rule covers the guide's timing category, wherever each value is stored: `measurement-time` in `measurement-document`, `analysis-sequence-start-time` and `analysis-sequence-end-time` in `analysis-sequence-document`, and the custom data export time in `data-system-document`. The postdoc rewrites the dates from both instruments in this pattern before placing them in their fields.